**Who should be writing the token file: my server or something inside the sandbox?**

*First time running an agent on a linked customer's bill, and I'm unsure where my back end's job stops.*

The work has two halves under Linked billing (Claude Platform OAuth, in beta), where each customer's OAuth access token bills only that customer. Your back end sends every new token to code in the sandbox, and the channel that carries it is one you build yourself. The disk write belongs to the code inside the sandbox, which runs as the agent's user and puts the token in the credentials file.

Check the remaining lifetime before each write. The token going into the file must have more than 30 seconds left before its `expires_at`.